A developer building a Model Context Protocol (MCP) server for a pizza shop wants customers to pick several toppings in one step. So far the server asks once per topping, which users find tedious.

The fitting feature is the multi-select enum for elicitation, the MCP mechanism for asking the user for input that the client displays. SEP-1330, a Standards Track proposal created on 2025-08-11, introduced these schemas. Elicitation does not support arbitrary JSON types such as arrays and objects, so that clients can display choices easily, but the proposal reasoned that choosing several values from a fixed list is easy to implement. The developer declares a field with `type: "array"` and lists the toppings under `items`.

SEP-1330 has Final status and is preserved as a historical record. Later protocol changes are not reflected in it, and the current MCP specification and its changelog hold the authoritative requirements.